A person working with Claude in a Slack channel may want a request to draw on a service linked to their personal claude.ai account rather than only on what an admin set up for the channel. Claude Tag permits this once the person has given Claude permission, and the access covers that person's requests only, not those of other channel members. The links involved are the connectors on the person's claude.ai account.